Editors at a spy-thriller audio-drama studio want to spot-check every turn that the backup model wrote when Claude Fable 5.2 would not. The developer's filter looks for handoff markers in the response content, and it keeps missing some turns.

Those are sticky turns. With the Claude API's beta `fallbacks` parameter, a fallback model can serve a turn that has no `fallback` block in `content`. The served-by signal that covers such turns is an entry of type `fallback_message` in `usage.iterations`. It must be paired with `stop_reason`, because the fallback model can also refuse, and a final `"refusal"` leaves nothing served:

```bash
if [ "$(echo "$response" | jq -r '.stop_reason')" != "refusal" ] && \
   echo "$response" | jq -e '[.usage.iterations[]? | select(.type == "fallback_message")] | length > 0' > /dev/null; then
  echo "queue this turn for editor review"
fi
```

Only responses that pass both tests go to the editors.